Someone who wants to search Infobip's docs from Claude, or browse through them there, can use a plugin made for that purpose. The Claude marketplace lists it under the name Infobip Documentation, and its page is claude.com/marketplace/plugins/infobip-documentation. Both searching and browsing are named in the one-line summary at the top of that marketplace page.